**Are intranet addresses sent to Anthropic's site safety check?**

*I run IT for Claude Desktop on third-party (3P) and figured the built-in browser never sends internal sites.*

Not always. In Claude Desktop 20.24353.0 or later, the built-in browser skips sending the address when the name has no public domain, such as `wiki.acme.corp`, or when the device finds the site only at private IP addresses. An internal site under a public domain, such as `wiki.example.com`, is sent for the check in two cases: its name has a public IP address, or the device can't look the name up. A lookup can fail, for example, when the VPN is off or when only your proxy knows the name.